Walter is an accountant with a small practice. One of his clients, a restaurant owner, mentioned doing QuickBooks bookkeeping in Claude, and Walter wonders if he should add the same thing or if there is something meant for people in his profession.

The Intuit QuickBooks listing in the Claude marketplace on claude.com has a line addressed to him. It reads: "Accountants: use Intuit Accountant Suite [Beta]. Available in the U.S. only." The listing therefore points Walter to Intuit Accountant Suite, which carries a Beta label, rather than to the Intuit QuickBooks Plugin his client uses. He should also note the closing words about availability in the U.S. only before he plans around it.